**An older API version choice may not hold back claude.ai saves**

When the served version of an organization-owned Claude Enterprise plugin was last chosen through the Plugins API, administrator saves in claude.ai stay unserved until someone selects them. That protection has a date condition. A choice made through the API earlier than November 8, 2026, counts as one made in claude.ai. Sending a fresh `POST /v1/organizations/plugins/{plugin_id}` request with the version members should get replaces it. The thing being replaced is the plugin's pin, its permanent attachment to a selected version.